**I've got a batch of people to drop from Premium to Standard on our Claude Team plan. Should I just go down the member list changing each Tier dropdown?**

Don't use the per-member Tier dropdown for a group downgrade. Change the totals in one submission instead: open Organization and access, click "Manage" under Total seats, click "Add or change seats," and set both the Premium and Standard numbers together. You're allowed to set Premium lower than the number of members currently holding Premium seats, and those members are shifted onto Standard seats automatically at renewal. The constraint is on the other number: your Standard total can't go below your current billable members.